While building a podcast app that suggests related episodes, a developer writes a small Python helper that looks up her key in the environment and hands it to the embedding client. The app uses Voyage AI by MongoDB, an embeddings provider, since Anthropic has no embedding model. Embeddings are numeric representations of text for measuring semantic similarity.

Her helper duplicates what the `voyageai` Python library already does. A client created with no arguments automatically uses the `VOYAGE_API_KEY` environment variable:

```python
import voyageai

vo = voyageai.Client()
```

When the key lives somewhere other than that variable, the `api_key` argument supplies it explicitly:

```python
vo = voyageai.Client(api_key="<your model API key>")
```

Either form yields a client ready to embed episode descriptions. If the key is a model API key from MongoDB Atlas, the package must be version 0.3.7 or later.